**Where it applies** is the area on a Claude Tag bundle's page that controls which parts of Slack receive the bundle's access. To use it, open the bundle on the **Bundles** tab. Turn on the switch for **Slack** or for a workspace, or select **Add place**, pick a channel under **Where**, and select **Add**. Finish with **Save changes**. A bundle attached to a public channel grants its access to anyone who joins that channel.